**One slow approval prompt is blocking all my other Claude Managed Agents tool calls because I `await` inside the stream loop. Better pattern?**

Don't await the work there. After every event, Anthropic's TypeScript reference custom tool loop calls `updateTasks`, which builds `steps`, a map of needed work keyed `${step.name} ${call.id}`, and reconciles it with `tasks`, a map of `AbortController` objects:

```typescript
for (const [key, task] of tasks) {
  if (!steps.has(key)) task.abort();
}
for (const [key, start] of steps) {
  if (tasks.has(key)) continue;
  const task = new AbortController();
  tasks.set(key, task);
  start(task.signal).catch((error) => {
    if (task.signal.aborted) return;
    console.error(error);
    process.exit(1);
  });
}
```

New steps start without an `await`, so calls get answered side by side, and obsolete ones are aborted. An aborted task's error is ignored; any other is logged and ends the process. Your `callTool` and `approvedByUser` functions receive the `AbortSignal` and should stop when it aborts.